The start command returned, the prompt came back, and nothing else appeared. A developer making a beekeeping log assistant can't tell whether his local agent server is up, and he doesn't know which container's output to read.

In the Docker Compose stack for self-hosted Claude Managed Agents, the server's service is called `cma-server`. From the release archive's `compose` directory, he follows its log by name:

```bash
docker compose logs -f cma-server
```

The line to watch for contains `msg="cma-server listening"`. Once it appears, he presses Ctrl+C to stop following the log.

That message isn't the last check. The next step is to ask the server whether it is ready, with `curl -s http://127.0.0.1:8400/cma-server/readyz`. A ready server's answer includes `"status":"ready"`.